Anthropic's async tool loop program, which calls the Claude Messages API directly and runs a slow tool in the background, has a short list of requirements. It needs the latest version of the SDK and a credential that the SDK can find. On a developer's own computer, a CLI sign-in provides one, and other kinds of credentials exist as well. The C# program has one more requirement: .NET 9 or later.